**Getting back a closed Claude Code session tab in VS Code**

Closing a session tab by mistake in the Claude Code extension for VS Code became easy to reverse in version 2.1.139, dated May 11, 2026. Cmd/Ctrl+Shift+T brought back the last session tab you had closed. Users who wanted to configure that key behavior could do so through the setting named `claudeCode.enableReopenClosedSessionShortcut`.